An MCP server that reads a sampled message has to handle both a lone content block and a list of blocks, because the Model Context Protocol schema (version 2026-07-28) permits either. A plain text answer can arrive as a single block, while two tool calls arrive as an array. Each block is a `SamplingMessageContentBlock`, held in the `content` field of `CreateMessageResult`. That result type, deprecated under SEP-2577, takes three members from `SamplingMessage`: `role`, `content` and `_meta`.